Subtract `iat` from `exp` on two decoded Microsoft Entra tokens meant for Claude API Workload Identity Federation, and matching claim layouts can give very different results. A span that reaches as far as 24 hours is normal for the managed identity path, for example on an App Service app. A span that by default falls randomly between 60 and 90 minutes is normal for a `client_credentials` token, the kind an AKS pod obtains through Entra Workload Identity.